The `connectors_used_count` field, found in `cowork_metrics` and `chat_cowork_unified_metrics.sessions` of Claude Enterprise Analytics API user activity, counts successful connector calls from Cowork cloud sessions. Those sessions run in Anthropic-managed environments instead of on the user's machine. For dates before November 9, 2026, the field leaves out most of these calls. The count for the most recent available day can also be low until the next day's data arrives.